A direct connection to academic standards in all 50 U.S. states, together with teaching skills grounded in learning science, are the examples Anthropic gives of the premium Claude capabilities it makes available to American K-12 schools and districts. Both come as part of Claude for Teachers, which is free for qualifying organizations through July 30, 2028.